Cash flow is tight at a small theater company that is adding a subtitle-drafting tool built on Claude in Microsoft Foundry. The treasurer asks the developer when money actually leaves the account and whether anything must be paid up front.

Nothing is bought ahead of time. Claude in Microsoft Foundry has no prepaid credits, and its only payment model is arrears (postpaid). As the tool runs, Anthropic reports usage to the Azure Marketplace hourly as a quantity of Claude Consumption Units (CCUs), the invoicing unit fixed at $0.01 USD. Those hourly reports lead to monthly invoices. The treasurer should also know that metering is pre-tax: 6,000 CCU stand for $60 USD in fees, and the Azure Marketplace handles tax.